**What's `*.frame.claudeusercontent.com` for, and can I avoid allowing it on my runners?**

That wildcard host supports the Artifact tool. A Claude Code self-hosted environment (public beta on Team and Enterprise plans) needs egress to it on port 443 only when the Artifact tool is available for sessions in your organization, and the defaults for that vary by plan.

To keep the tool disabled, set this variable on the runner, the process that runs cloud sessions inside your network:

```bash
CLAUDE_CODE_DISABLE_ARTIFACT=1
```

The tool then stays off regardless of the organization setting, so sessions on that runner have no need for the host.